Mei, a backend developer at a furniture retailer, told her bulk job of product descriptions to stop. Checking on it afterward, she finds that a few more requests finished after she gave the order, and she starts to file a bug.

This is expected behavior in the Message Batches API of the Claude API. After a POST to the beta endpoint `/v1/messages/batches/{message_batch_id}/cancel` initiates cancellation, the Message Batch enters a state called `canceling`. While the batch is in that state, the system may complete any requests that are in progress and non-interruptible, and only then finalize the cancellation. Mei's code should allow for that interval. She can read the canceled total in `request_counts` and check the individual results within the batch to see which requests were canceled.